**One identifier follows a vault through its life**

Filling a vault with a credential, attaching it to a session and archiving it all refer to the vault the same way in Claude Managed Agents (beta). A vault stores credentials for MCP servers, and its identifier is recognizable by the `vlt_` prefix, for example `vlt_01ABC...`. `credentials().create`, the session builder's `.addVaultId(...)` and `vaults().archive` each take it. With the Anthropic Java SDK, a program reads this identifier from `vault.id()` on the object that `vaults().create` returned.

```java
var vault = client.beta().vaults().create(VaultCreateParams.builder()
    .displayName("Alice")
    .build());
System.out.println(vault.id()); // "vlt_01ABC..."
```